**`REVIEW.md` includes go one level deep**

Includes in Code Review's `REVIEW.md` don't nest. Code Review, the pull request review feature of Claude Code, expands `@` lines only in the root `REVIEW.md`, so every file of review instructions has to be listed there. An `@` line inside an included file, or inside a subdirectory `REVIEW.md`, stays as plain text; `@` references inside an included skill file follow different handling. A Markdown link to another file isn't an include either.